### `stream`, `send`, `for`: the sequence in a basic tool loop

`client.beta.sessions.events.stream(session.id)` starts the basic Claude Managed Agents loop for custom tools in Python. Inside its `with` block, the client sends the `user.message` that gives the agent its task, and only afterwards begins `for event in stream:`. A stream can fail or end without an error before the turn is over, so a robust client reconnects until it reads the status that ends the turn.

```python
with client.beta.sessions.events.stream(session.id) as stream:
    client.beta.sessions.events.send(
        session.id,
        events=[{"type": "user.message", "content": [{"type": "text", "text": "Run the tests."}]}],
    )
    for event in stream:
        ...
```